Procurement professionals should be free to focus on delivering on mission: that is the goal stated in one Claude marketplace listing. The means it offers is to let AI agents reach what it calls "reliable, LLM-friendly federal procurement competitive intelligence," with LLM short for large language model. The server that the listing credits with providing this access is Tango, a plugin for searching US government contracting data.